**"Which ceiling did we hit?" in a subtitle pipeline**

After a batch of documentary subtitles failed with HTTP 429 errors from the Claude API, a producer asked the developer two questions: what are our ceilings, and how close were we? The pipeline had saved only the response bodies, so the developer was left estimating from job counts.

Both answers travel in the response headers. Headers matching the pattern `anthropic-ratelimit-*-limit` carry the limits, and headers matching `anthropic-ratelimit-*-remaining` carry the remaining quota. The asterisk is a wildcard, so the 429 handler can record every header that begins with `anthropic-ratelimit-` and ends in `-limit` or `-remaining`.

These values matter because a 429 can come from requests per minute, input tokens per minute or output tokens per minute. Saving `retry-after` as well captures the number of seconds to wait before the next attempt.